Two things are lost when brand enforcement runs in Claude Cowork without a working folder: guidelines saved in an earlier session cannot be loaded, and guidelines produced during the present conversation are not kept for later sessions. The user has two ways forward, either choosing a folder and running the command again, or going ahead with guidelines that last for that one session only. Claude lays out these consequences and options in the warning defined by the enforce-voice command of Tribe AI's Brand Voice plugin.